Wasted tokens, verbose answers and extra tool calls on frontier Claude models can come from the prompt itself, Anthropic said in September 2026. Telling such a model to "think step by step in a scratchpad" or to follow fixed steps can pile scaffolding onto its native reasoning. Boosters like "Be maximally thorough" or "CRITICAL: YOU MUST ALWAYS…" can produce wordiness and additional tool use. Rituals like "verify twice before responding" and "double-check your work" often get a literal reading. The article "Reducing cost and improving performance with Claude Platform" lists all three as prompting anti-patterns.